**Porting agent security code from Java to Go**

Moving a Claude Managed Agents (beta) configuration between SDK languages means renaming fields. A Java or PHP program lists a web tool's sites in `allowedDomains` and sets approval in `permissionPolicy`; Go and C# capitalize the first letter, giving `AllowedDomains` and `PermissionPolicy`. The credential field `injectionLocation` turns into `InjectionLocation`, and the toolset field `defaultConfig.enabled` into `DefaultConfig.Enabled`. Go and C# code also refers to the network setting as `Networking` and the spending cap as `Budget`.